An Android app built on the Zoom Video SDK needs to reach two things, the SDK itself and a Token API, and one component can sit between them and the user interface. In the design from the partner-built Zoom plugin for Claude, that component is the Session ViewModel / Controller: the Android UI layer calls it, and it talks to both the Token API and the Zoom Video SDK for Android. The layout comes from the Android architecture concept in the plugin's Video SDK skill, found in Anthropic's knowledge-work-plugins repository on GitHub.